Twelve tools appear under the Tools heading of one data connector's page in the Claude marketplace. Two of them are `queryData` and `execData`. Three have names referring to keys: `getPrimaryKeys`, `getImportedKeys` and `getExportedKeys`. Two refer to procedures: `getProcedures` and `getProcedureParameters`. The remaining five are `getCatalogs`, `getSchemas`, `getTables`, `getColumns` and `getIndexes`. This set of tools belongs to CData Connect AI.